A dental clinic's scheduling app gives its hosted agent a tool of the developer's own design for looking up open appointment slots. The developer declared the tool, started a run, and wrote an event loop that only prints text and watches for the end. Nothing in that loop ever touches the slot lookup.

The missing piece is a branch for custom tools. Claude Managed Agents ships a prebuilt toolset, `agent_toolset_20260401`, with tools such as `bash`, `read` and `write`. A custom tool is one the developer adds beyond that set. Calls to it arrive on the session's event stream as `agent.custom_tool_use` events, and the client's runtime code has to handle each one.

The loop therefore needs to match on `agent.custom_tool_use` and route every occurrence to the app's slot-lookup handling. If the agent checks three different days, all three events need handling.